**How to sign out a Claude Enterprise member whose laptop was stolen**

The Claude Enterprise Admin API has a beta endpoint, `POST /v1/organizations/users/{user_id}/sign_out`, that ends a member's Claude sign-ins on all browsers and devices while leaving their membership in place. A lost or stolen device is one of its intended uses, along with security incidents and account investigations.

1. **Prepare the key ahead of time.** The organization's primary owner creates an Enterprise Admin API key with the `write:members` scope (permission), which the sign-out requires. Adding `read:members` lets the same key find people by email. A `write:members` key is valid only in the organization where it was made, so linked organizations each need a separate one.

2. **Find the member's ID.** Filter the member list by `email`. Capitalization doesn't matter, and common variants of the address still match: `jane+hiring@example.com` locates `jane@example.com`.

3. **Send the sign-out.** The request carries no body, only the `id` in the path. In the Python SDK the method sits under `client.beta`.

```python
import anthropic

client = anthropic.Anthropic()

for member in client.organization.users.list(email="jane@example.com"):
    user = client.beta.organization.users.sign_out(member.id)
    print(f"id: {user.id}")
```

4. **Check the response.** A 200 comes back with the member object, showing the same role and fields as before.

Each sign-out request must include `anthropic-beta: admin-user-sign-out-2026-10-08`. The SDK and the `ant` CLI attach that header themselves. When an installed version has no sign-out method or command, call the endpoint over HTTP and set the header by hand, since leaving it out produces a 400 whose message names the required value.